**Web search** has no toggle to turn on in unified Claude, the experience that combines chat and Claude Cowork in one conversation. Claude searches the web when doing so helps with what you asked. Organizations retain a control: on Team and Enterprise plans, an Owner can turn web search off for the organization as a whole.